The `canUseTool` callback in a TypeScript Agent SDK app may see one permission request twice: once before a connection drops and again afterward. For that reason it should be idempotent per request ID. The repeat happens because the SDK takes the unresolved permission requests that Claude Code reports with a successful `initialize` and hands every one to the callback, just as `reinitialize()` redelivers them after a transport gap. The app doesn't need to read that list itself; it is the `pending_permission_requests` array.